Links are the only form in which test-split transcripts, artifacts and judge explanations appear on an extra hillclimb results page, the static HTML page built beyond `report.html`. The test split is the held-out set of an eval hillclimb, the round-by-round improvement of a Claude app. The page points to each such file without quoting or embedding its contents, and the session that proposes changes never opens those files.